Counting the containers in the Docker Compose quickstart for MCP tunnels (Claude Platform, research preview) gives three, and only two of them form the tunnel. One container, `hello-mcp`, holds the sample MCP server that Claude is meant to call. The remaining pair, the proxy (`mcp-proxy`) and `cloudflared`, is what the term "tunnel stack" refers to. A developer reading the Compose file can treat `hello-mcp` as a separate neighbor running next to that stack.